**The harness is part of the result: a research-agent evaluation of Claude**

A score for a research agent describes a model together with its tasks, settings, and tools. Anthropic's run of DeepResearch Bench II on November 3, 2026 shows how much has to be specified.

The benchmark, published by Li et al. in 2026 (arXiv:2601.08536), spreads 132 tasks over 22 domains and grades answers with expert-derived binary rubrics. Anthropic drew 50 tasks from across all themes, half English and half Chinese, and allowed one attempt per task in each of 3 runs per setting.

A setting paired a model with an effort level, the control that trades cost for intelligence. Claude Sonnet 5.5 ran at `high` and Claude Opus 5.5 at `medium`, while Claude Fable 5.1 and Claude Fable 5.2 each ran at `low`, `medium`, and `high`. All used the Messages API with adaptive thinking. The three released models had the production safety classifiers on. Fable 5.2 was still unreleased and saw 46 tasks, with the four biology tasks left out.

For tools, the agent had search and fetch, hosted by the evaluation harness, and no shell. The Anthropic web index behind them contained nothing dated after March 17, 2026. Each task's source article was filtered out, as were the benchmark's paper and dataset. Roughly one fetch in four failed, and a task took 12 to 33 searches.

One tool rule fell unevenly. Queries over 120 characters were shortened at the last whole word, and the agent was told so. Fable 5.2 had 57% to 59% of its searches cut, Sonnet 5.5 had 49%, and the remaining settings had 26% to 31%. Follow-up runs on November 6 and 7, 2026 found that refusing long queries instead did not measurably change Fable 5.2's gap to Opus 5.5.